A law clinic student facing a new legal issue needs to know which statutes to check, which areas of case law to investigate, which regulatory frameworks apply and which Westlaw search terms to try. A roadmap with those four elements is offered as leads and frameworks only, never as authoritative citations, and the student has to verify and develop each item. The skill that builds it is `research-start`, part of "Claude for Law School Clinics" (the legal-clinic plugin) in the anthropics/claude-for-legal repository that Anthropic keeps on GitHub.